**Q: Running self-hosted Claude Managed Agents with the Docker Compose stack. Where is the API port exposed, how do I move it, and does my Docker version matter?**

The Compose stack publishes port 8400, the port for API requests, on the Docker host's loopback address, `127.0.0.1`. To publish it on another address, set `CMA_PUBLISH_ADDRESS` in `.env`.

Your Docker version does matter: run Docker Engine 28.3.3 or later. Under some earlier releases, machines on the host's local network can reach a port that is published on loopback. On such a release, publishing port 8400 on `127.0.0.1` doesn't reliably keep it local to the host.